**Where does the tunnel actually keep the domain that it saved? We have both Kubernetes and Compose installs.**

The setup component of a Claude Enterprise MCP tunnel stores the domain at its first run. You remove it when correcting a domain or ID with a setup-issued server certificate.

On Helm, it is the `tunnel-domain` key of the `mcp-tunnel` Secret (substitute your install name if it differs):

```bash
kubectl -n mcp-tunnel patch secret mcp-tunnel -p '{"data":{"tunnel-domain":null}}'
```

After that patch, new pods can't start until setup passes.

On Docker Compose, it is the file `data/tunnel-domain` in the first host's deployment directory:

```bash
sudo rm data/tunnel-domain
```

Either way, run setup immediately after the removal. On a research preview tunnel, do this only on release 3.0.0 or later.